Four assumptions can mislead a Claude Enterprise admin who automates Claude's GitHub access in Slack. One is that listed repositories show all access; some goes unlisted. Another is that code can shut out hand edits, yet claude.ai edits stay possible and the later change wins. A third is that any organization can add repositories, which organizations with restricted changes can't do. The last is that code reaches every Bundle, though some accept changes in claude.ai alone. These are the limits on managing a Bundle's write access and read-only repository lists with the beta Claude Tag API.